**Why a delivered async result can be misread**

A Claude model used with async tools on the Messages API, for example `claude-opus-5-6`, might read a slow job's outcome as text inside another tool's output, mention it to the user, and then wait. One cause is timing: the application sent the late `tool_result` together with a response that had paused on an unfinished server tool or MCP connector call. The API doesn't reject that request. To avoid the problem, hold the late result when `stop_reason` is `pause_turn` and send it following the next unpaused response.